**Inference hooks requests are signed by Anthropic. Can I trust the file name, MIME type and bytes in a file frame?**

Treat them as untrusted. A file frame describes an upload to your AI security server (file checks are in beta, for Claude Enterprise organizations), and much of it originates with the caller.

The caller can pick `file_name` and can influence both `media_type` and `size_bytes`. Nothing requires any of the three to match the real file. The name may also have been cleaned or shortened by Anthropic.

The bytes need the same caution. `data`, inside `file.content`, is what the caller sent, with no checking. It may be malformed, or it may be crafted to harm a parser, so handle it as hostile input when your server opens it.